**How do I log the names of discovered tools from a stream?**

*I expected tool search results to come as deltas on the search call's block, but I'm not finding them there. Claude API, streaming on.*

They come in a separate block. After the search pattern is streamed, the stream pauses while the tool search tool runs. A new `content_block_start` event then delivers a `tool_search_tool_result` block, and its `tool_use_id` equals the `srvtoolu_...` ID of the search call:

```sse
event: content_block_start
data: {"type": "content_block_start", "index": 2, "content_block": {"type": "tool_search_tool_result", "tool_use_id": "srvtoolu_xyz789", "content": {"type": "tool_search_tool_search_result", "tool_references": [{"type": "tool_reference", "tool_name": "get_weather"}]}}}
```

The block's `content` has type `tool_search_tool_search_result`. Read `tool_name` from each entry in its `tool_references` array to get the names for your log, and use `tool_use_id` to tie them to the right search.